**Two refusals from the model gateway, two settings**

A screenwriting-software company sends `claude-opus-4-6` traffic through a model gateway. After upgrading self-hosted Claude Managed Agents from 0.16.0 to 0.20.0, long sessions fail and the gateway throttles other requests.

Each symptom has its own workaround.

For upgrades from 0.17.0 or earlier, long sessions fail if a model gateway, proxy, or inference provider refuses compaction requests. The fix is to list each model ID under `compaction.summary_triggers` with a token count that's 60% of that model's context window.

For upgrades from 0.16.0 or earlier, a model gateway or Amazon Bedrock might refuse or throttle requests for 128,000 output tokens on `claude-opus-4-6` or `claude-opus-4-7`. In that case, set this for those models under `models.settings`:

```yaml
max_tokens: 64000
```

Each setting is needed only where the matching refusal or throttling occurs.